Halfway through a long migration running in a background session, Carla realized she had picked the wrong model and too little effort. In the past she would send the correction from `claude agents` and then wait for the turn to finish before it took hold.

That wait ended with Claude Code 2.1.290 (October 5, 2026). The release changed three commands, `/model`, `/effort` and `/rename`, when they are sent from `claude agents` to a busy background session. They began applying right away instead of when the turn ends.

One detail calls for care: no confirmation is shown before the change applies. Carla opens `claude agents`, makes sure she is addressing the migration session, and sends `/model` or `/effort`. If she also wants a clearer session name, `/rename` takes effect just as promptly, even while the session is working.